An internal form at a pet food manufacturer lets engineers escalate stubborn failures from the scripts that configure Claude in Slack. It asks for a screenshot and a rough time. The developer redesigning it wants one required field that points to the exact call.

That field should hold the `request_id`. With the Claude Tag API, a beta available to Claude Enterprise organizations only, the value is in the response body, and it is what to include when contacting support. The scripts therefore need to keep the body of a failed response, or at least copy `request_id` out of it, instead of recording only the HTTP status. The form can then pass the value along unchanged in the message to support.